# Glossary: six terms for scheduled deployments in Claude Managed Agents

These definitions apply to Claude Managed Agents, a beta feature of the Claude API (header `managed-agents-2026-04-01`).

**Scheduled deployment.** A resource that lets an agent start sessions by itself on a recurring cron schedule.

**Wall-clock matching.** The rule that decides when a schedule fires. The cron expression is compared literally with local time in the schedule's `timezone`, an IANA identifier such as `"America/Los_Angeles"`. In `America/New_York`, `"0 20 * * *"` means 8:00 PM under EST and under EDT alike. Two exceptions follow: a local time that a spring-forward day lacks, such as 2 AM, is not triggered, and a time that a fall-back day repeats fires twice.

**Budget.** An optional object (`budget`; `Budget` in C# and Go) passed on create or update, shaped like a session budget: `{"type": "limit", "max_list_cost": {"amount": "2000", "currency": "USD"}}`. The amount counts cents, so this one is $20. Each started session pauses with `budget_reached` once its own list cost reaches the cap.

**Deployment run.** The record of one attempt to start a session. Attempts can fail, for instance because the `environment` resource was archived or session creation was rate-limited, so runs track success and failure apart from any session's lifecycle.

**`session_id` and `error`.** The run fields that show the outcome. A successful run holds the `session_id` of its active session (Java `sessionId`, PHP `sessionID`, C# and Go `SessionID`). A failed run holds an `error` whose `type` gives the reason session creation was rejected, such as `environment_archived_error`, `agent_archived_error` or `session_rate_limited_error`.

**Deployment run events.** Webhook events that report each scheduled run's outcome. The `data.id` of a `deployment_run` event is the run ID, which `GET /v1/deployment_runs/{deployment_run_id}` accepts. Deployment events cover the deployment's lifecycle changes, while session events, on the event stream or webhooks, cover the session itself.